**Cosine similarity in the RAG pipeline**

Cosine similarity measures the cosine of the angle between two vectors. In the retrieval-augmented generation (RAG) pipeline taught in Claude Academy's "Building with the Claude API" course, the vector database uses it to decide which stored embeddings are most similar to the embedding of the user's query. Embeddings are lists of numbers that represent text, so each one can be treated as a vector. The chunk whose embedding is the closest match is retrieved and placed in the prompt for Claude.